**Briefing: duty-based claims in the claim-chart templates**

*Subject.* Anthropic's litigation-legal plugin, in the GitHub repository anthropics/claude-for-legal, supplies its claim-chart skill with baseline element lists. This briefing covers three that depend on a duty owed by someone. All are subject to the controlling jurisdiction's law and should be confirmed before mapping.

*Breach of fiduciary duty.* The baseline has four parts. A fiduciary relationship must exist, and a fiduciary duty must have been breached, whether the duty of care, the duty of loyalty, or the duty of good faith. Causation follows, and then damages or, in equity, unjust enrichment / disgorgement.

*Delaware.* The same template flags Delaware's framework, which distinguishes the duty of care from the duty of loyalty (including good faith) and applies the business judgment rule as a presumption. Conflict transactions receive entire fairness review. For derivative claims, the template adds, demand futility and derivative standing rules bring significant procedural elements.

*Aiding and abetting breach of fiduciary duty.* Here the breach is the fiduciary's, and the defendant's conduct is a separate element. The four baseline items are the existence of a fiduciary duty, breach of that duty by the fiduciary, knowing participation in the breach by the defendant, and damages proximately caused.

*Fraudulent concealment.* This template sits among the intentional torts, and the duty in it is a duty to disclose. Its five elements are concealment or suppression of a material fact, the defendant's duty to disclose, intent to defraud (concealing with the purpose of inducing reliance), a plaintiff who was unaware and would not have acted as it did with knowledge, and damages.